Command-line flags such as `--max-turns 5` reach the Claude CLI from a GitHub Actions step through an input named `claude_args`, which forwards extra arguments directly. Claude Code settings travel separately in `settings`, written as JSON inline or referenced by the path of a JSON file. Both inputs belong to the Claude Code Base Action, `anthropics/claude-code-base-action`.

```yaml
claude_args: |
  --allowedTools "Bash(git:*),Read,Glob,Grep"
  --max-turns 5
```